`desktop_claude_ai_import` is the telemetry event that Claude Desktop on 3P, the desktop app running on a third-party inference provider, logs for each claude.ai history import. For imports done by sign-in, the event names the source organization. Admins can use it to count who has imported. It requires OpenTelemetry export to the organization's collector with `otlpDesktopLogLevel` set to `info`, on Claude Desktop 2.26454.0 or later.